A help desk ticket might arrive from `jane+hiring@example.com` while Claude Enterprise knows the same person as `jane@example.com`. The Claude Admin API still finds her, since its address matching tolerates common variants like this one and treats uppercase and lowercase letters alike. The lookup is done through the member list: send `GET /v1/organizations/users` with a key that holds `read:members`, and supply the address in the `email` filter. In the Python SDK:

```python
import anthropic

client = anthropic.Anthropic()

matches = client.organization.users.list(email="jane+hiring@example.com")

for member in matches:
    print(member.id)
```